A US DMCA notice may be the wrong tool when the host, the material or the person who posted it is located beyond US jurisdiction, and sometimes it has to go out alongside a notice under a local regime. This follows from §512 being US federal law that reaches only service providers subject to US jurisdiction. For that reason Claude is told to flag any of those three foreign elements when it runs `/ip-legal:takedown`, the takedown skill in the ip-legal plugin of Anthropic's claude-for-legal repository.